Pasting a single secret string into a config file is how a developer has connected every outside service to her ski-resort snow-report app. She plans to do the same for Claude on her AWS account, until a colleague mentions that AWS offers better-regarded ways in.

Claude in Amazon Bedrock (`bedrock-mantle`) supports three authentication paths:

1. **Bedrock service role (recommended):** uses AWS-managed keys for the most secure, long-lived access.
2. **IAM assumed roles:** identity-federated access with a 12-hour maximum session, where requests are signed with temporary credentials from AWS STS.
3. **Bearer tokens:** call the endpoint without signing; AWS names this token an Amazon Bedrock API key.

Her habit corresponds to the third path, which is the least preferred, because AWS recommends signing with temporary AWS credentials whenever possible. Bearer tokens are for software that can't sign requests. If her app can sign, she should choose one of the first two.